# Worked example: one user, two email addresses, one timeline

An analyst wants a single timeline for an employee, combining `Activity` records from the Claude Compliance API's Activity Feed with events already in a security information and event management (SIEM) system such as Splunk, Datadog, Microsoft Sentinel or Cribl. The employee's email address changed partway through the period.

**First attempt.** The analyst matches on `actor.email_address`. Because the address changed, that key does not hold the timeline together.

**Second attempt.** The analyst switches the primary join key to `actor.user_id` and maps it to the identity provider's stable user identifier. This opaque account identifier is the same in every Compliance API endpoint and activity payload, and a new email or display name leaves it untouched. The email field drops to a fallback role: it matches directory email when no stable ID is available.

**Filtering by actor.** Some rows lack these fields. `actor.type` is the discriminator that says what kind of actor produced the activity, and `actor.user_id` and `actor.email_address` are present when its value is `user_actor`. The analyst tests the type before reading either field.

**Adding context.** Three more joins fill in the timeline:

- `actor.ip_address` links to network, VPN and endpoint logs.
- `actor.user_agent` links to endpoint and device inventory and shows the client app that made the request.
- `created_at` supports time-window correlation with any other source.

The first two need the same type check, since some actor types, including `anthropic_actor` and `scim_directory_sync_actor`, carry neither an IP address nor a user agent.